At month's end, the owner of a used car listing assistant finds several retries that were billed at full price and asks whether the discount can be claimed now. She also hopes to recover the cost of the refused requests and of the server tools that they ran.

Fallback credit, the Claude Platform beta that lowers caching cost on a retry after a refusal, covers neither wish. It is not a refund: the refusal and any server tools that ran before it aren't paid back. It is not retroactive either: once a retry has been served at the normal price, no credit is applied to it later. A retry that the API rejects is different, because it isn't billed. To get the discount on future retries, her app sends `fallback-credit-2026-07-01` on the original request and redeems the token within 5 minutes.